A marketer who has just run a webinar often needs the same material in several forms: an article for the blog, a thread for LinkedIn, and a few short posts for social channels, all sounding like the brand. Claude Cowork can draft that set from the one talk. The 10-minute Marketing walkthrough for this job on Claude Academy is titled "Repurpose content across channels."